An application that reaches Claude through Microsoft Foundry has stable access to schema-constrained responses, and so does one that calls the Claude API directly. On the Amazon side, the same status holds for Amazon Bedrock, for Amazon Bedrock (bedrock-runtime) and for Claude Platform on AWS. Claude Models on Google Cloud offer it too, whether Anthropic or Google manages the deployment. The feature available across all seven of these listings is structured outputs.